**Content scanning: set in claude.ai, reported by the Plugins API**

Content scanning has two halves in Claude Enterprise. The switch is an organization setting in claude.ai, and the outcome shows up in the Plugins API, in a field called `content_scan`. With the setting on, plugin versions are scanned as they are newly stored, although claude.ai exempts some of them. Two kinds of organization are not offered the feature: those using customer-managed encryption keys and those using zero data retention.